**If I pass custom `instructions` for compaction, does the summarizer see less? I assumed it skipped Claude's thinking anyway.**

It sees the same material in both cases, and thinking is part of it. On-demand compaction on the Claude API (beta `compact-2026-09-04`) sends the conversation with `"compaction": {"type": "summarize"}` and returns a summary block. The summarizer reads the entire conversation, including thinking from earlier turns, whether or not you supply an `instructions` string. What `instructions` replaces is the summarization prompt.

The summarization call also gets no special treatment on safety: the safeguards that apply to your other requests apply to it too. It can therefore end with `stop_reason` `"refusal"`, in which case you carry on without a summary.